**Q: I'm new to Claude Code hooks. Which one do I use if I want to stop Claude from running a dangerous command before it happens, not just hear about it afterward?**

Use PreToolUse. Hooks are pieces of deterministic code that Claude Code runs at fixed points in its loop, and PreToolUse is the one that fires before a tool call. That timing makes it the enforcement primitive: your code sees the call while it is still pending and can block it before it runs. Its counterpart, PostToolUse, fires only after a tool call has succeeded, so it is too late to prevent anything. To block from PreToolUse, print JSON with `permissionDecision` set to `deny` and exit zero, or skip JSON and exit with code 2.